Attaching a second user-assigned managed identity to an Azure resource can break a Claude API integration whose token request doesn't say which identity it wants. With no system-assigned identity on the resource, the request fails immediately. With one enabled, the failure is quieter: Azure falls back to the system-assigned identity, and the resulting Microsoft Entra token no longer satisfies the `oid` match in the Anthropic federation rule. Azure's recommendation, to always select the identity explicitly, avoids both outcomes: include `client_id=<IDENTITY_CLIENT_ID>` in the request.